**What do I have to install to use my own connectors with Claude in a Slack channel?**

Nothing. Personal connectors in Claude Tag, announced by Anthropic on September 24, 2026, have no installation step. You ask @Claude in a channel for something that only you can reach. When a request of yours needs one of the connectors on your Claude account, Claude asks you the first time and then uses it in the thread. Availability depends on your plan: at the announcement, the feature was rolling out on Team plans, with Enterprise to follow.